A freelance web developer wants to change how much Claude Code asks for approval while he works through a site redesign, and he would like to do it from the keyboard in the middle of a session.

`Shift+Tab` cycles the permission modes. It moves through `default`, which the mode indicator labels Manual, and `acceptEdits`, and then through `plan`, `bypassPermissions`, and `auto` where those are available.

The same key has other jobs when a prompt is showing, so he should check the screen before pressing it. At the plan approval prompt, `Shift+Tab` approves the plan. On a file permission prompt, it closes the comment field if one is open. If no field is open, it picks the option that allows the action for the rest of the session, provided the prompt offers that option.